**Q: Zoom Video SDK, Linux, C++. How do I subscribe to session events?**

A: Register a delegate on `IZoomVideoSDK`, the SDK's main interface. `IZoomVideoSDKDelegate` is the class that holds the event callbacks for session events, such as `onSessionJoin()` and `onSessionLeave()`. You pass a pointer to your delegate to `addListener` to register it, and to `removeListener` to remove it:

```cpp
virtual void addListener(IZoomVideoSDKDelegate* listener) = 0;
virtual void removeListener(IZoomVideoSDKDelegate* listener) = 0;
```

Each method takes a single `IZoomVideoSDKDelegate*` argument named `listener`, and each is declared `void`, so neither returns a value.